Before her bot can show up in a Zoom call, Hana needs it to learn which meeting to enter, what the password is, and when it begins. She also wonders what the bot should do if that lookup fails.

Step 1 of the flow in the Meeting SDK Bot (Linux) guide, part of the partner-built Zoom plugin in anthropics/knowledge-work-plugins, handles this through Zoom's REST API. The bot sends a GET request with a bearer access token:

```bash
curl "https://api.zoom.us/v2/meetings/{meetingId}" \
  -H "Authorization: Bearer YOUR_ACCESS_TOKEN"
```

The example response includes `id`, `topic`, `start_time`, `password` and `pmi`. From it the bot stores three things: the meeting number, the password and the start time. On failure the guide is blunt: "ABORT. No meeting info = cannot proceed." Hana writes her startup code so that a failed REST call ends the run instead of moving on to the join step.